# Design note: evidence sources for a drug discovery workflow in Claude

This note assigns Claude for Life Sciences integrations to the questions that a drug discovery group asks. A connector links Claude directly to an outside platform or database; a Desktop Extension does so in the Claude Desktop App.

**Which targets deserve attention?** The Open Targets connector answers this one. It gives Claude access to the Open Targets Platform, which serves to identify and prioritize therapeutic drug targets on the basis of disease associations.

**Which molecules act on a target?** ChEMBL is the fit here. Its connector opens a manually curated repository of bioactive molecules with drug-like properties, together with their biological targets and quantitative activity measurements.

**What do the pathology slides show?** The Owkin connector powers Pathology Explorer, an Owkin AI agent that turns H&E pathology slides into insights that can be queried. It serves drug discovery and development as well as clinical research.

**Which hypothesis holds up best?** ToolUniverse supplies 600+ vetted scientific tools, with which Claude can explore a large hypothesis space, weigh competing hypotheses against each other, and iterate through fast-to-slow analysis cycles. It comes as a Desktop Extension, so this part of the workflow takes place in the Claude Desktop App.

**What has been reported ahead of publication?** The bioRxiv / medRxiv connector lets Claude search, retrieve and analyze preprints in the biological and health sciences. These manuscripts precede formal journal publication and have not been through peer review, so the group labels evidence from them as preprint evidence.